A new hire at a board-game publisher has cloned Anthropic's desktop-control example from GitHub and must report where the team would make changes. The example is the computer use reference implementation, `computer-use-demo` in `anthropics/claude-quickstarts`, and it divides up like this:

- `Dockerfile` defines the containerized environment.
- `computer_use_demo/tools` contains the implementations of the computer use tools.
- `computer_use_demo/loop.py` is the agent loop, which calls the Claude API and runs the tools.
- A web interface covers the container, the loop and the tools.

To try `computer_toolset_20260801`, he first chooses a model that supports it, such as `claude-opus-5-6`, and then selects the toolset under **Tool Versions** in the web interface's sidebar. The model choice matters: Claude Opus 4.7, Claude Opus 4.6, Claude Sonnet 4.6 and Claude Opus 4.5 support computer use only through `computer_20251124`, which requires a beta header.